`x_api_key` is an example of a custom header name to delete from `inference.headers` before running self-hosted Claude Managed Agents 0.20.0. Unlike 0.18.0, that release reads each underscore in a name as a hyphen, which turns the example into the reserved `x-api-key`, and the server doesn't start with a reserved name. Repeated names block startup as well, so when two entries differ only by `_` and `-`, keep one of them.